A federation issuer's `max_jwt_lifetime_seconds` has to cover the Microsoft Entra tokens that Azure workloads exchange for Claude API access, and their lifetime depends on the path. Managed identity tokens span up to 24 hours from `iat` to `exp`, so those workloads need `86400`. The Claude Console wizard's `7500` and the 1-hour default both cause rejection. On Azure Kubernetes Service, `client_credentials` tokens default to a random 60 to 90 minutes, which `7500` covers unless a tenant token-lifetime policy or Continuous Access Evaluation extends them. A longer accepted lifetime keeps a leaked token exchangeable for longer.